In the Claude for Manufacturing plugin, `onboarding` step 10 makes an exception for a rate that is already set as an environment variable, such as `MFG_LABOR_RATE`. If a user types a value for that rate, the skill does not store it, does not put it in the approval draft and does not repeat it. It says by name that the variable is set and wins, and that the variable is where the rate gets changed.